Picture an MCP server reporting a single file, `file:///project/src/main.rs`, of MIME type `text/x-rust`. It signals that more results may follow through `nextCursor`, hints at 600000 milliseconds of freshness through `ttlMs`, and confines caching to one authorization context through `cacheScope`. In the Model Context Protocol 2026-07-28 schema, that `resources/list` answer takes the form of this `ListResourcesResult`:

```json
{"resultType": "complete", "resources": [{"uri": "file:///project/src/main.rs", "name": "main.rs", "title": "Rust Software Application Main File", "description": "Primary application entry point", "mimeType": "text/x-rust", "icons": [{"src": "https://example.com/rust-file-icon.png", "mimeType": "image/png", "sizes": ["48x48"]}]}], "nextCursor": "eyJwYWdlIjogM30=", "ttlMs": 600000, "cacheScope": "private"}
```